**Is "run in order, bail on the first error" allowed for a batch of Claude tool calls, or does the Messages API expect every call to execute?**

It's allowed. The API prescribes no execution order, so for tools with ordering dependencies you may run the batch sequentially and stop at the first failure. Every `tool_use` block still needs a `tool_result` in the next user message, so mark each skipped call with `is_error: true` and a brief reason:

```json
{
  "type": "tool_result",
  "tool_use_id": "toolu_03",
  "is_error": true,
  "content": "Not executed: the preceding reserve_seat call failed."
}
```

For your own tools this strategy is a choice. For the computer use and browser use tools it is required, and each of those tools defines the exact text to return for skipped calls.